**Four mistaken readings of tool permissions in Claude Managed Agents**

Tool-use events in Claude Managed Agents report the result of a permission check in `evaluated_permission`, and most add an `evaluation` object naming the policy behind it. These four readings are wrong.

**"With `auto`, a person still sees calls first."** The `auto` policy hands the decision to the server and is not a human checkpoint. A call that the server considers safe executes unseen, possibly with effects that cannot be undone. A tool whose calls need review beforehand takes `always_ask`.

**"A denial under `auto` proves that the call was risky."** That holds when the evaluation's `reason_code` is `high_risk`. A denial marked `indeterminate` carries no such judgment. It can come from the organization being out of credits or at a spend limit, for example.

**"`"allow"` on my custom tool means that it already ran."** A custom tool is one that your application executes. On an `agent.custom_tool_use` event, `"allow"` says that the call is yours to run. Your code still has to run it and send back a `user.custom_tool_result` event.

**"An old event with no `evaluation` says nothing about the policy."** For events recorded before the field existed, the outcome identifies the policy:

| Top-level value | Read the policy as |
|---|---|
| `"allow"` | `always_allow` |
| `"ask"` | `always_ask` |